Marta maintains a support assistant for a bicycle retailer. Each request to Claude carries a long system prompt with store policies, a few tool definitions for order lookups, the customer's messages, and sometimes an attached repair manual. Her spreadsheet for estimating request size only adds up what the customer typed, and she wonders whether she has to measure the other parts one at a time.

She doesn't. Token counting in the Claude API, called as `client.messages.count_tokens()` in Python, returns a number of input tokens that covers everything in the request: the system prompt, the messages with their files, and any tools. One count of the request she plans to send, made with the model that will answer it, replaces the spreadsheet. One condition applies to the manual: token counting can't count a file sent by URL or file ID, so she supplies it as base64 for the count.